`BetaClaudeCodeRBACGroupStatus` is a union type defined by the beta Claude API's RBAC (role-based access control) Groups resource for Claude Code managed settings. A union type takes one of several listed forms, and this one has three:

```
BetaClaudeCodeRBACGroupStatus = BetaClaudeCodeRBACGroupStatusActive or BetaClaudeCodeRBACGroupStatusDeleted or BetaClaudeCodeRBACGroupStatusUnknown
```

The same resource also defines an object type, `BetaClaudeCodeRBACGroupManagedSettingsSummary`.